**Spacing calls to Test a Telemetry Destination**

The Claude API's beta Test a Telemetry Destination endpoint, `POST /v1/organizations/telemetry_destinations/{destination_id}/test`, asks callers to wait 10 seconds between tests of one destination. A request sent sooner may be answered with status 429. The waiting period is stated for repeated tests of the same destination, so a script that retests one `destination_id` should pause for 10 seconds before each new call.